Marta, a cloud administrator at an insurance broker, was asked to check the throughput caps on a Claude workspace. Every snippet she has saved expects an Anthropic API key, yet her company uses Claude Platform on AWS and what she holds is an AWS access key ID and secret key.

Those AWS credentials are the right ones. On Claude Platform on AWS, a curl call to List Workspace Rate Limits (`GET /v1/organizations/workspaces/{workspace_id}/rate_limits`, in the beta API reference) is signed with AWS SigV4, AWS's request-signing scheme. Two curl options take the place of the `Authorization: Bearer $ANTHROPIC_API_KEY` header used at `api.anthropic.com`:

```bash
--aws-sigv4 "aws:amz:$AWS_REGION:aws-external-anthropic" \
--user "$AWS_ACCESS_KEY_ID:$AWS_SECRET_ACCESS_KEY"
```

The last part of the first option, `aws-external-anthropic`, is the signing service name. The second option joins the key ID and secret with a colon. Her full request also sends the `x-amz-security-token`, `anthropic-workspace-id` and `anthropic-version: 2026-10-21` headers.